The math-proof plugin for Claude Code, from Anthropic, asks users to add an `"env"` block once to `~/.claude/settings.json`, or to `.claude/settings.json` in the directory they run from to limit it to that directory. In order, the three lines allow long responses, keep sub-agents in the foreground by turning background tasks off, and give a silent worker sub-agent four hours before it is cut off. Every session that reads the file is affected, so the lines should be removed when one stops using the plugin.

```json
{
  "env": {
    "CLAUDE_CODE_MAX_OUTPUT_TOKENS": "128000",
    "CLAUDE_CODE_DISABLE_BACKGROUND_TASKS": "1",
    "CLAUDE_ASYNC_AGENT_STALL_TIMEOUT_MS": "14400000"
  }
}
```